**Mapping is fixed, sync is done, and now Claude says we're out of seats. How?**

Look for ghost accounts. These are the accounts originally provisioned with the wrong email during an Okta SSO/SCIM email mismatch, which affects Enterprise plans and Console organizations using SCIM provisioning. They may still exist in your Claude organization, occupying seats that can never be used. If ghost accounts occupy all of your contracted seats, new logins fail with an out-of-seats error even though the mapping is now correct.

Contact Claude Support to have the ghost accounts deprovisioned. Once they are removed, people with the corrected email may need to be re-invited or re-provisioned before they can use a seat.